`ANTHROPIC_COMPLIANCE_ACCESS_KEY` and `ANTHROPIC_ADMIN_KEY` are the two environment variables used with the shell samples for Claude's Compliance API. The first holds a Compliance Access Key and the second a Console Admin API key, so setting one does not overwrite the other.

```bash
export ANTHROPIC_COMPLIANCE_ACCESS_KEY=sk-ant-api01-...
export ANTHROPIC_ADMIN_KEY=sk-ant-admin01-...
```

The cURL examples read `$ANTHROPIC_COMPLIANCE_ACCESS_KEY`. Substitute `$ANTHROPIC_ADMIN_KEY` to call the Activity Feed with the admin key.